**Shell and working directory of a Claude Code `command` plugin source**

A `command` plugin source in `marketplace.json` names a shell command that prints a plugin directory's path. Claude Code runs it through `sh`, or through `cmd.exe` on Windows. The working directory is the user's home directory. For that reason, the `command` value should give an absolute path or a command on `PATH`, as in `my-tool claude-plugin-path` when `my-tool` is on `PATH`.